**Q: Who do I contact to get EFS? Anthropic, or our cloud provider?**

That depends on where you use Claude. Access to Enterprise Frontier Safeguards (EFS), which is in beta, has three routes:

- **Amazon Bedrock:** you get access through AWS.
- **Claude Models on Google Cloud (Google managed):** you get access through your Anthropic account team.
- **Otherwise:** use the Programs page in the Claude Console.

On the Console route, look for **Enterprise Frontier Safeguards** on the Programs page, and apply for it if it isn't shown. After Anthropic confirms that your organization is eligible, an Organization Admin accepts the terms from that same page. You then follow the EFS setup guide for your platform.